`matter-close`, the skill that closes matters in the litigation-legal plugin of Anthropic's claude-for-legal repository, does not re-open them. It gives a different route for a closed matter that comes back, for example through an appeal or related litigation: open a new matter, and have it reference the closed one in `matter.md`. That file is the per-matter document the plugin keeps in each matter's folder for intake context.